**`EnforcedSpendLimitReachedException` and its Ruby counterpart**

`EnforcedSpendLimitReachedException` (Java, PHP) and `EnforcedSpendLimitReachedError` (Ruby) are the Claude API SDK classes for one error code, the one that the Messages API adds to a 429 when the monthly spend cap is reached. `RateLimitException` in Java and PHP and `RateLimitError` in Ruby catch them too, since a class also catches its subclasses. The spend-limit class therefore belongs above the general 429 class.

```php
try {
    // Claude API call
} catch (\Anthropic\EnforcedSpendLimitReachedException $e) {
    // spend cap
} catch (\Anthropic\Core\Exceptions\RateLimitException $e) {
    // other 429 responses
}
```